**Our nightly job uses Message Batches. Can those costs go to the linked customer too?**

No. Linked billing, a beta feature of Claude Platform OAuth, can't charge a customer for a request to an endpoint that doesn't support billing customers, and Message Batches is one of those, as is Claude Managed Agents. The Messages API (`/v1/messages`, except with billable code execution) and OpenAI SDK compatibility (`/v1/chat/completions`) can bill a customer.

The other case that can't be charged is a customer whose organization isn't eligible, such as one billed through a cloud marketplace (AWS, Google Cloud, or Azure) or one with only a Claude subscription and no Claude API access of its own. In both cases, you serve the traffic by sending requests that you pay for.